# Four Mistaken Beliefs of New Claude Platform Developers

**"An API key is the only credential that works."**
API keys are one option. Signing in with the `ant` command-line tool (`ant auth login`) is another, and it is the recommended one for local development. Claude Platform also accepts App Attest and Workload Identity Federation as ways to authenticate. Workload Identity Federation is the one to set up when code runs in CI or on a server that has an identity provider.

**"A C# team has no official library to call Claude with."**
C# has a client SDK, a library for calling the Claude API from code in that language. Python and TypeScript have one as well, and the list continues beyond those three. The Client SDKs reference documentation covers these and the other client libraries.

**"Printing the text of a reply is all there is to learn about responses."**
Printing text completes a first call, but working with the Messages API involves more. Stop reasons, which report why a response ended, count as a core pattern. They sit in the same group as multi-turn conversations and system prompts, so a developer should learn the three together.

**"The platform offers question answering and little else."**
A single question and answer shows only the entry point. The Features overview is the place to browse everything Claude can do, and its catalog includes context management, structured outputs and tools. Those three are examples and not the whole list, so a developer with an unusual requirement should look through the overview before building a workaround.